**Input and grading sign-offs as the deliverable**

The input sign-off and the grading sign-off are the two approvals always needed when building an eval for a Claude-powered application: the eval's user confirms that the cases are the ones they care about and that the grading measures the right thing. These approvals are the product of the work. Forty plausible-looking inputs and a sensible-looking rubric, generated without ever being shown to that user, add up to an eval that nobody trusts.